How should an insurance-quote agent handle tools that come and go? Its developer rebuilds the tool list on every request to Claude Fable 5.1, tailoring descriptions to the policy type and dropping tools that no longer apply. The logs fill with `tool_schema_changed` and `tool_set_changed`.

Both patterns are breaks in preserved thinking. The Claude API compares tools as full definitions (name, description and `input_schema`) before honouring a replayed `thinking` block, so an edited definition or an added or removed plain tool invalidates the thinking minted earlier.

Two rules prevent this. Freeze every tool's text when the conversation starts, and send that text unchanged until it ends. When availability must change, add or withdraw tools by reference instead of rewriting the list. Reordering the frozen tools does no harm. For a new definition, the `inline-tools-2026-09-15` beta allows appending a `tool_addition`.